Class announcements on a dance studio's PHP website are drafted by Claude, with an output limit sized to fit just the announcement. The old model did no reasoning. After the switch to Claude Sonnet 5.6, some drafts stop short, and the page code trips over a first content block that has no announcement text.

Both symptoms trace to thinking, which Claude Sonnet 5.6 can't have disabled. Thinking uses output tokens, so a limit tuned for text alone is too tight. The developer raises `maxTokens`, the PHP and Java name for `max_tokens` (C# and Go call it `MaxTokens`). Responses can also start with `thinking` blocks, so the code needs to read content blocks by `type`.

For code that formerly ran without thinking, the recommended starting effort is `low`, set through `output_config.effort`. At that level Claude Sonnet 5.6 thinks less, though it also checks its work less.